**How to label a weakly supported section in Brand Voice guidelines**

These steps follow the guideline-generation skill of Brand Voice, Tribe AI's plugin for Claude Cowork, using the Tone Matrix section of a brand guideline as the case.

1. Rate the section. A Tone Matrix is High when explicit tone guidance exists for the context and observed behavior matches it. Tone inferred from 3+ examples of content in that context is Medium. Tone resting on 1-2 examples, or extrapolated from similar contexts, is Low.

2. Check a Low rating against the general criteria, of which at least 2 must be met: only one source, reliance mainly on indirect evidence, a need for significant interpretation, conflicts between sources left unresolved, and limited specificity. A Low section is a best-effort recommendation, and review by the team is strongly recommended.

3. Put the score next to the section header. The skill instructs Claude to use this layout:

```markdown
## Voice Attributes (Confidence: High)
[content]

## Tone Matrix (Confidence: Medium)
[content — note: no official social media guidelines found, tone inferred from email patterns]
```

4. For any Medium or Low section, add a brief note saying why confidence is limited and what would raise it.

5. Create an open question with the matching priority. Low confidence combined with a conflict gives High Priority, Low confidence combined with a gap gives Medium Priority, and Medium confidence combined with a minor inconsistency gives Low Priority.

6. Attach a recommendation to each open question. It should be one that would lift the section's confidence score if confirmed.